A marketing coordinator at a furniture retailer wants help from Claude with her website analytics, but her manager has asked two things first: could an add-on change anything in their analytics setup, and is it an official Google product? The plugin she is looking at on the Claude marketplace is GA4 Skills by Automations.app, which works with Google Analytics 4 (GA4). Its listing answers both questions. The skills are described as read-only. They are also independent: Automations.app made the plugin, and Google neither created nor endorses it. She can tell her manager that the plugin comes from a third-party developer and that its skills are limited to reading, then add it with the listing's "Add to Claude" button if they decide to go ahead.